`ExpiresInSeconds`, passed in `FileUploadParams` to `client.Files.Upload` in the Anthropic C# SDK (12.41.0 or later, no beta header), is fixed once the upload is made. The Claude Files API doesn't allow that expiry to be changed afterward. A file uploaded with `ExpiresInSeconds = 86400`, for example, keeps its one-day lifetime, which can't be made longer or shorter later.